The cold-start-interview skill in Anthropic's ip-legal plugin (claude-for-legal repository) advises users to connect a research tool before their first trademark clearance. It says that without one, every citation is flagged as unverified, and that with one, citations are verified against a current database. In Cowork the tool is connected under Settings → Connectors. In Claude Code the user authorizes it when a skill prompts.